When a mod in a Claude Code plugin says `allow` to tool calls that an eval run's own permission check refused to allow, `claude plugin eval` flags it. The command, which scores a plugin against test cases, reports that a plugin's permission hook approved calls or tried to allow calls. The place to make the repair is the mod's `tool.check` handler. Once that handler no longer allows the calls, rerun the eval suite.